# Troubleshooting the orchestration mode example (Python, Claude API)

Anthropic's `orchestration_mode.py` example runs `claude-opus-5-6` in a session-level mode where substantive requests are split among parallel subagents through a tool named Workflow. System messages inserted mid-conversation, called mode reminders, tell the model whether the mode is active. That feature needs a supporting model and platform.

**The agents examined the wrong files.**
Check where you launched the script. It should be started from the directory you want the agents to work in. To review a repository, move to its root and then run:

```bash
python orchestration_mode.py "Review this repository for flaky tests and propose fixes."
```

**Subagents started although the prompt never asked for them.**
This is the intended behavior. For a substantive task with the mode on, `claude-opus-5-6` is expected to run a few scouting bash commands, dispatch Workflow unprompted, and then synthesize what the subagents report into a final answer.

**The mode is on, but a short question produced no fan-out.**
The mode reminder instructs the model to stay solo on trivial or conversational requests. A direct reply to such a message does not indicate that the mode failed.

**Only the first of the two printed answers used subagents.**
The entry point turns the mode off between its two turns:

```python
agent = ModeAgent(MODEL)
print(agent.turn(task))
agent.set_mode(False)
print(agent.turn("Briefly summarize what you found above, no fan-out needed."))
```

`ModeAgent` is the example's agent loop class, and a new instance starts with the mode on, so `task` runs under orchestration. After `set_mode(False)`, the follow-up in the same session carries an exit notice, and Workflow is back to per-request opt-in.